Where a solo lawyer's matter documents really sit could be Dropbox, OneDrive, Google Drive, a local filesystem, or the storage built into a case-management tool. The system that tracks the cases might be Rocket Matter, Smokeball, PracticePanther, MyCase or Clio, or it might be spreadsheets, paper files or something else. Claude asks solo practitioners about both during setup, in the office management questions of the `/cold-start-interview` skill in Anthropic's claude-for-legal litigation-legal plugin.